**Listing instructions that are written on request**

Arjun's Model Context Protocol (MCP) server composes deployment instructions from live infrastructure data, so the text differs from one read to the next. With no fixed files to hash, he simply left the file list out of the catalog entry.

That entry is invalid under the MCP Skills Extension (SEP-2640, created 2026-04-23). In a `skills/list` result, each skill (a directory of instructions with a `SKILL.md`) needs a `resources` field, normally an array of files with digests and sizes. A skill whose content is generated dynamically carries the string `"dynamic"` in place of the array:

```json
{
  "uri": "skill://deploy-steps/SKILL.md",
  "frontmatter": {
    "name": "deploy-steps",
    "description": "Deploy a service to the current environment"
  },
  "resources": "dynamic"
}
```

Arjun sets this value instead of omitting the field. Since SEP-2640 is Final and preserved as a historical record, changes made after finalization are found in the current MCP specification.